**Detecting a mid-run model swap in a Claude Code subagent**

If a foreground subagent changes models partway through, for instance from `claude-sonnet-4-5` to `claude-haiku-4-5`, a PostToolUse hook on the `Agent` tool can see the sequence. The models appear in the order they were used, and back-to-back uses of the same model count as a single item. A run with no swap does not get the list, so hooks should allow for its absence. In `tool_response`, this array is `modelsUsed`.

```json
"resolvedModel": "claude-sonnet-4-5",
"modelsUsed": ["claude-sonnet-4-5", "claude-haiku-4-5"]
```